A developer building a pull-request bot for an open-source charting library limits how many tokens each agent turn may produce. She worries that the limit will cut work off midway and wants a reference point.

Output caps are one of the Claude Platform levers that trade cost for intelligence. Anthropic's runs on its SWE-bench Pro coding subset used a 16,384-token cap per turn, with these cutoffs:

- Claude Opus 5.5: 2 attempts at `xhigh` effort, none at `low`, `medium` or `high`.
- Claude Sonnet 5.5: none at `medium` or `high`.
- Claude Fable 5.2: 8 of 463 attempts at `high`, counted as failures, and none at `low`.

In those runs, the cutoffs for Claude Opus 5.5 and Claude Fable 5.2 fell at the highest effort level each was run at. She can test 16,384 tokens on her own tasks and count cutoffs separately per model and effort level.